**Case study: two teams ask for an orchestrator**

An orchestrator is a frontier Claude model that runs the main loop and hands bulk subtasks to lower-cost worker models. On the Claude Platform it is built with multiagent orchestration in Claude Managed Agents, where you define an orchestrator agent and the subagents it may call, and give every one of them its own model.

**Team A** runs a migration agent in which step two depends on the result of step one, step three on step two, and so on. That is one dependent chain. In every case Anthropic measured on earlier models (the harder BrowseComp set and DeepWideSearch), work of this shape, and work that fits in one context without a long cost tail, went better with the orchestrator's model running alone at lower effort. Independent external work found the same pattern. Team A lowers effort instead of adding subagents.

**Team B** answers routine lookup questions, most of them cheap and a few very expensive. This long cost tail matches one of only two situations where Anthropic saw delegation come out ahead: an easy slice of BrowseComp, measured on earlier models. The other was work larger than one context window, on an internal defect-search benchmark. Team B still has to test before committing, because the long-tail result counted only problems that the delegated setup got right in every run. Accuracy has to be measured along with spend.

Team B writes an outcome check for each sample task, such as a passing test, a closed ticket or a correct row count, and logs cost per task next to the score. The orchestrator then has to beat the single model's full curve of score against spend across effort levels. A win over the default-effort point alone does not qualify.